**Calling Remove Federation Rule Workspace with curl**

The Claude API's beta Remove Federation Rule Workspace endpoint disables a workload identity federation rule for one workspace. With curl, the call looks like this:

```bash
curl https://api.anthropic.com/v1/organizations/federation_rules/$FEDERATION_RULE_ID/workspaces/$WORKSPACE_ID \
    -X DELETE \
    -H 'anthropic-version: 2026-10-21' \
    -H "Authorization: Bearer $ANTHROPIC_API_KEY"
```

Despite the variable name `ANTHROPIC_API_KEY`, the bearer value must be an OAuth access token with the `org:admin` scope. An Admin API key placed there is not accepted.